A platform engineer at a logistics firm, Tomasz, has been handed the ID of one team's area in the company's Claude platform account. He needs to look at how it is set up now and then change it, without touching any other team's area.

In the beta organization API on the Claude platform, that area is a Workspace, and one path serves both reading and changing it:

```
GET  /v1/organizations/workspaces/{workspace_id}
POST /v1/organizations/workspaces/{workspace_id}
```

Tomasz puts the ID in place of `{workspace_id}`. Sending `GET` runs Get Workspace and retrieves that single Workspace. Sending `POST` to the identical path runs Update Workspace. The method for an update is `POST`, the same one that creates a Workspace at `/v1/organizations/workspaces`. What marks his request as an update is the `workspace_id` at the end of the path.